**Q: I want to alert when work in my Claude API environment gets stale. Does the stats response give the age of the oldest item, and does it only consider items nobody has picked up?**

You get a timestamp from which you can work out the age. The `oldest_queued_at` field in the `BetaSelfHostedWorkQueueStats` object, returned by the beta endpoint `GET /v1/environments/{environment_id}/work/stats`, holds the RFC 3339 timestamp of the oldest item in the work stream.

Despite the word "queued" in its name, the field spans both queued items and pending ones, where pending means polled but not acknowledged. The oldest item may therefore already be with a worker. When the stream is empty, `oldest_queued_at` is null, so your alerting code should handle null before parsing the value as a date.